`BetaOrganizationInvite` is the object type returned by Get Invite, one of the beta organization endpoints of the Claude API. When you call `GET /v1/organizations/invites/{invite_id}` with the ID of an invite, the response is a `BetaOrganizationInvite` object that represents the one organization invite matching that ID.